**Where Permission Comes From Under the GNU GPL v3.0**

The THIRD_PARTY_NOTICES.md file in Anthropic's anthropics/skills repository lists FFmpeg 7.0.2 under the GNU General Public License v3.0 and reproduces the license text. Sections 9, 10 and 11 explain how someone comes to hold rights in a "covered work", a work that the License governs.

Holding a copy needs no agreement. Section 9, "Acceptance Not Required for Having Copies", lets anyone receive or run the Program without accepting the License. The same is true of ancillary propagation that happens solely because peer-to-peer transmission was used to receive a copy. Modifying or propagating a covered work is treated differently. Nothing but the License permits those acts, and they infringe copyright without acceptance, so doing them indicates acceptance.

Section 10, "Automatic Licensing of Downstream Recipients", identifies who grants the rights. Each time a covered work is conveyed, the recipient automatically receives a license from the original licensors to run, modify and propagate it, subject to the License. The party that conveyed it has no responsibility for enforcing compliance by third parties.

Rights also pass through an "entity transaction": one that transfers control of an organization or substantially all its assets, subdivides an organization, or merges organizations. When propagation results from such a deal, each party receiving a copy also receives the licenses its predecessor in interest had or could give. It also gains a right to the Corresponding Source, the work's source code, if the predecessor has it or can get it with reasonable efforts.

Section 11 adds patents. Each contributor, a copyright holder who authorizes use under the License of the Program or a work it is based on, grants a non-exclusive, worldwide, royalty-free patent license under its essential patent claims covering its contributor version.